After scrubbing a leaked map-server key from a drone-survey support chat, a developer searches the saved Claude API history, finds no match, and sets `prefix_mismatch_behavior` to `"drop_block"` so that requests keep succeeding. The key may still be stored.

Claude's `thinking` and `redacted_thinking` blocks, which carry its earlier reasoning, can repeat a secret, personal data or injected text from earlier in the conversation. The developer cannot read or edit what is inside them, so a text search cannot clear them and a targeted fix is not possible.

`"drop_block"` does not solve this, because it leaves those blocks in the stored history. The app has to delete every `thinking` and `redacted_thinking` block after the first place the key appeared. If the key was in `system` or `tools`, it deletes all of them.